**The MCP Security IG and the Interceptors WG**

The Security Interest Group of the Model Context Protocol (MCP) community counts the Interceptors Working Group among its related groups. The link between them is enforcement: the Security Interest Group surfaces runtime security decisions, and interceptors are the primary enforcement point for those decisions.